**Shared mailbox search in Claude's Microsoft 365 connector**

The Microsoft 365 connector, when signed in with a work or school account, lets Claude search shared mailboxes that you have delegate access to. Both kinds of delegation count: full access to a shared mailbox, and folder-level delegation, where you might see only the inbox of someone else's mailbox. Claude follows the permissions you already hold in Microsoft 365, so any shared mailbox you can open in Outlook is searchable. Personal Microsoft accounts don't include shared mailboxes.